The "Validation Snapshot" in the Meeting SDK macOS Guide, part of the partner-built Zoom plugin in Anthropic's knowledge-work-plugins repository, lists the documentation and API reference material that the guide's coverage includes. Its docs coverage takes in get-started, integrate, start/join/auth paths, default UI, custom UI, service quality and error-code pages. A second entry describes the API reference snapshot, which includes class/protocol maps, globals/functions pages and file-level references.